A gym's workout-plan service, written in Java, needs to put a flag, a count and a label into extra body fields of a Claude request. The builder method expects something other than a plain `boolean`, `int` or `String`, and the developer has begun writing a separate converter for each type.

One factory method covers them all. In the Anthropic Java SDK, `com.anthropic.core.JsonValue` represents a JSON value, and the most straightforward way to make one is `JsonValue.from(...)`. It takes `null`, booleans, numbers and strings:

```java
import com.anthropic.core.JsonValue;

JsonValue nothing = JsonValue.from(null);
JsonValue flag = JsonValue.from(true);
JsonValue count = JsonValue.from(42);
JsonValue label = JsonValue.from("Hello World!");
```

The results can go to `putAdditionalBodyProperty()` on a `MessageCreateParams` builder, the method for undocumented body properties. That method should be given trusted input only, because values passed to `putAdditional` methods can replace ones the client sets.